**External mode (`setup.enabled: false`) in the MCP Tunnels chart**

External mode, selected with `setup.enabled: false`, is how the Helm chart for MCP Tunnels (private beta) supports rendering manifests with `helm template` and applying them yourself through `kubectl apply` or kustomize overlays.

```yaml
setup:
  enabled: false
```

In this mode you provision the tunnel separately with the Tunnels API. Credentials go into Secrets created ahead of time, and the values `external.tunnelTokenSecretName` and `external.serverCertSecretName` refer to them.